**Briefing: Anthropic's Claude API skills and subagent migration kit**

In an article dated October 22, 2026, "Building agents: When to fold subagents into your main agent loop," Diane Sarkis wrote that Anthropic had recently released a set of Claude API skills. According to the article, they can help with most of the work of migrating a multi-agent system to a single agent loop. Subagents are agents with their own context window, tools and instructions, orchestrated by a coordinator. A single agent loop is one model with one context window running an open-ended tool loop.

The article named four skills:

- `/claude-api build-eval`, for creating eval sets
- `/claude-api prompt-audit`, for finding outdated instructions
- `/claude-api hillclimb`, for iterating against an existing eval
- `/claude-api cost-optimize`, for finding savings

Anthropic's migration kit chains these four together. The result is one guided workflow that covers both assessing a multi-agent system and moving it to a single loop. Teams that want to see the workflow before applying it can start with the included demo, which runs on a mock system, and then run the kit on their real agent.

The cost skill works on whichever design a team has. `/claude-api cost-optimize` profiles where an app's calls go and then proposes savings, drawing on options such as prompt caching, trimming unneeded input and output tokens, effort, and model choice. It offers these one change at a time, and the article says it can help bring both cost and latency down on a given design.